**Filtering and merging results without spending tokens**

Removing duplicates, merging results, looping, and filtering a list are jobs that need no subagent in a Claude Code dynamic workflow, which is an orchestration script Claude writes to coordinate many agents. These steps happen instantly, give exact results, and carry no token cost, because they are plain JavaScript placed between the calls that spawn agents. Token spending in a workflow comes from the subagents, not from this logic.